**Knowing whether a cost cut broke your Claude agent**

A change that lowers the bill for a Claude API agent can also make its answers worse, and spending figures alone will not reveal that. The safeguard is to build an eval before any optimization begins, and to have it score correctness alongside spend. The correctness score is the pass rate, which acts as the quality bar that later configurations must still clear. The spending measure beside it is cost per task.